**`CLAUDE_CODE_ENABLE_TASKS`**

`CLAUDE_CODE_ENABLE_TASKS` selects which kind of task-tracking tool Claude Code provides for keeping a todo list. Wherever the task-tracking tools are available, Claude Code supplies the four Task tools: `TaskCreate`, `TaskGet`, `TaskUpdate` and `TaskList`. Setting `CLAUDE_CODE_ENABLE_TASKS=0` makes it supply `TodoWrite` instead. Availability itself is a separate matter: the tools come by default on Claude Opus 4.7, Claude Sonnet 4.6, Claude Haiku 4.5 and earlier models, and other models need an opt-in.